A support engineer named Tomás maintained a custom command in Claude Code that took two values, a ticket number and a customer name. He had written it with dots to pick out each value, as in `$ARGUMENTS.0` and `$ARGUMENTS.1`, and wanted to bring it up to date.

Claude Code 2.1.19 (January 23, 2026) changed the indexed argument syntax, the way a command refers to one argument by its position. The dotted form `$ARGUMENTS.0` became the bracket form `$ARGUMENTS[0]`. His command text in the new syntax read:

```text
Draft a reply for ticket $ARGUMENTS[0] addressed to $ARGUMENTS[1].
```

The same release added a shorthand, `$0`, `$1` and so on, for accessing individual arguments in custom commands. With it, the line became shorter:

```text
Draft a reply for ticket $0 addressed to $1.
```